**Calls that the server closes**

A closed call, in a Claude Managed Agents (beta) session with async tools, is a tool call that the server has ended. The server can close one while the client's code is still running it, for example at an interrupt. It then ignores the client's result. Closing the call doesn't stop the client's code, and a self-hosted worker can also still run the call. The client should watch for the error result that the server writes.